A logistics clerk sends in a workbook that contains macros, along with a notes column where a few words in each cell are bold. After a small edit and a save, the clerk needs both the macros and the emphasis to still be there.

Anthropic's xlsx skill, in the anthropics/skills repository, names two options for `load_workbook`, the loading function of the Python package openpyxl. An `.xlsm` file loses its macros unless `keep_vba=True` is passed. Partly bold or italic cell text is flattened unless the file is loaded with `rich_text=True`.

```python
load_workbook("shipments.xlsm", keep_vba=True, rich_text=True)
```

The second option changes what the code reads. For a cell with partly bold or italic text, `.value` is then a `CellRichText`, not a `str`, so code that handles the clerk's notes has to expect that type.